Claude Cowork ran overnight through a 4,000-account list in Travis Bryant's territory scoring project at Anthropic. Bryant pointed it at the list once his scoring rubric was set. It scored each account one by one, drawing on deep web research, Salesforce data and BigQuery data. For every dimension of the rubric it produced a numerical score and a written rationale.